Serving one set of skills or MCP servers in Excel and another in PowerPoint, or limiting a user to certain Office hosts, requires the bootstrap endpoint (the admin's per-user config handler for the Claude for Office add-in) to know where the call came from. A value such as `claude-excel/1.4.2` supplies that: it names the host, which will be `word`, `excel` or `powerpoint`, followed by the add-in's build. That value arrives in the `X-Claude-User-Agent` header.

```
X-Claude-User-Agent: claude-<app>/<version>
```